**Is the advisor one long-lived thread that I need to shut down? And can I see what each consultation cost?**

It isn't long-lived, and you don't shut it down. In Claude Managed Agents (beta, `managed-agents-2026-04-01`), each time the working model consults its advisor, a more capable model named in the `multiagent` roster, the platform starts a fresh, short-lived thread. That thread terminates itself once it delivers the advice. Because every advisor thread has its own token usage, you can see when a consultation happened and price exactly what it cost. The consulting thread, the one that made the call, keeps its `running` status throughout the consultation and continues sampling after the guidance arrives.